An Amazon S3 bucket registered as customer-owned storage for the Enterprise Frontier Safeguards beta, but not yet activated, shows Needs setup in the Claude Console and `pending_configuration` in the Admin API. Activated with no workspace using it, the bucket is Ready, or `available`. With one or more workspaces set to use it, the pair is Active and `active`. A bucket used earlier by at least one workspace and now by none is Draining, or `draining`. The API reports these values in `status.type`.